Because a clinical trial protocol is a complex, high-stakes document that needs expertise from multiple disciplines, users of a generated draft are advised to bring in professionals before clinical study planning proceeds. Regulatory affairs specialists, biostatisticians and clinical trial experts are the ones named. The advice appears under the heading "PROFESSIONAL CONSULTATION STRONGLY RECOMMENDED" in the disclaimers of the clinical-trial-protocol-skill, which lives in the anthropics/life-sciences repository.